An MCP server inside your network can supply tools to a Claude Managed Agents session without an MCP tunnel, the mechanism Anthropic otherwise uses to reach such servers. With self-hosted sandboxes, currently in beta, your worker process can expose that server's tools to the agent, along with other tools you write yourself. Tools served from the worker this way are called custom tools.